**Server delays and pauses with async tools**

In Claude Managed Agents (beta), the server controls when the calls of an async-tools script proceed. It can delay a call while other calls run or wait on the developer. A delay is also possible while the agent responds, lists the thread's scripts, or ends one of them. The server can pause scripts while the agent has a lot of unread output. At a rate limit on your organization's sessions, it retries a script's call later, and the thread does nothing else until then.